After two laundry-pickup startups merged, their agent began mounting both companies' GitHub repositories in one session. Each has a folder of instructions named `deploy`, and the agent's own configuration attaches a third with that name. An engineer starts drafting a renaming plan, assuming one will overwrite the rest.

Claude Managed Agents (beta) doesn't hide skills that share a name. A skill is a directory of instructions with a `SKILL.md` file. When a repository skill has the same name as one attached through the agent's `skills` array, both are available. The same holds when the match comes from another mounted repository. The agent receives each skill with its own path.

Renaming isn't required to keep all three `deploy` skills reachable. It also means a repository skill can't be used to replace an attached one simply by reusing its name.